Suppose a dashboard for Claude Managed Agents should light up an indicator when the agent reasons about a task. The dashboard needs a signal that reasoning is taking place, and the session supplies one among its session events. That signal is empty of text, so the dashboard has nothing from it to print and must supply its own label, such as "Reasoning". The event to watch for is named `agent.thinking`.